**Planning memo: does moving clouds remove the Claude prefix check from scope?**

**Question.** We return thinking blocks to `claude-opus-5-5` (Claude Opus 5.5) through the Claude API and are considering another platform. Should we still plan for the prefix check, the comparison of `system`, `tools` and earlier messages ahead of each returned thinking block?

**Finding on platforms.** Keep it in scope. The feature is marked stable on the Claude API, Claude Platform on AWS, Amazon Bedrock, Amazon Bedrock (bedrock-runtime) and Microsoft Foundry. It is also marked stable on Claude Models on Google Cloud, in the Anthropic managed form and in the Google managed form.

**Finding on models.** Changing families doesn't take us off the list. The stable feature names nine supported models: `claude-haiku-5-5`, `claude-sonnet-5-5`, `claude-sonnet-5-6`, `claude-opus-5-5`, `claude-opus-5-6`, `claude-mythos-5-1`, `claude-mythos-5-2`, `claude-fable-5-1` and `claude-fable-5-2`.

**What decides our workload.** On these models, the deciding question is who manages the conversation history.

- If Claude Managed Agents, Claude Code or claude.ai manages it, we change nothing.
- If the Claude Agent SDK manages it, we change nothing provided that the system prompt we pass to the SDK never varies.
- If our own code manages it, the code must be append-only, with nothing rewriting requests on the way. Append-only means resending assistant turns exactly as returned, reusing one copy of `system` and `tools`, and adding updates only as new messages at the end that stay there.

**Open item.** Our inventory service manages its own history and uses the MCP connector. Append-only habits alone don't clear it, because the tool list of each MCP server also has to be pinned. That work goes on the plan whichever platform we pick.